**Stopping a join that would fail**

Missing media permissions and a fatal network score are severe enough that an app should keep a user from joining a Zoom meeting, while recoverable problems call for guidance and a retry path. To tell these cases apart, the app runs diagnostics with Zoom's Probe SDK first and only afterward displays the Meeting SDK join button. The partner-built Zoom plugin in `anthropics/knowledge-work-plugins` describes this pattern in its `probe-sdk` skill under the name "Meeting Pre-Join Readiness Gate."